`null` in the `diagnostics` field of a Claude Messages API response has two readings when the request named a real `previous_message_id`. Cache diagnostics, which compares a request with its predecessor, found no divergence, so `usage.cache_read_input_tokens` decides the rest. A high count means the prompt cache hit. A low or zero count means the two requests matched, yet there was no cache entry available to read.